# `WorktreeCreateHookInput` and `WorktreeRemoveHookInput` in the TypeScript Agent SDK

`WorktreeCreateHookInput` and `WorktreeRemoveHookInput` are the inputs of the `WorktreeCreate` and `WorktreeRemove` hook events in the TypeScript Agent SDK. Each adds one required string to `BaseHookInput` beyond its event name, and the two strings are named differently. The create input has `name`, while the remove input has `worktree_path`.

```typescript
type WorktreeCreateHookInput = BaseHookInput & {
  hook_event_name: "WorktreeCreate";
  name: string;
};

type WorktreeRemoveHookInput = BaseHookInput & {
  hook_event_name: "WorktreeRemove";
  worktree_path: string;
};
```